A prospective buyer of a meeting-notes product asks its founder a direct question: could Anthropic ever keep a transcript sent to Claude? The product's Claude API organization has zero data retention (ZDR), and the founder is about to answer "never."

An accurate answer includes two exceptions. With ZDR or HIPAA arrangements in place, Anthropic may still retain data where the law requires it, or where its automated trust and safety systems have flagged the data. If a chat or session is flagged, Anthropic may retain the inputs and outputs for up to 2 years.

The founder can say that ZDR prevents prompts and responses from being stored at rest after the API response is returned, and then state both exceptions and the 2-year limit. Switching to HIPAA readiness would not remove them.